A team lead named Viktor is choosing how much access to give the Terraform project that manages his company's Anthropic setup. One part needs only a single workspace. Another part has to act across the whole organization and pulls in shared modules.

The Anthropic Terraform provider's docs recommend least privilege: prefer workload identity federation or a key scoped to one workspace. Viktor uses a workspace-scoped key for the first part.

For the part that uses an organization-level credential, the docs give three steps. Pin every module's version, commit `.terraform.lock.hcl`, and review changes to both. The same docs warn that provisioners, `external` data sources, and other providers can read the Anthropic credentials in the environment and in `~/.config/anthropic`. Viktor adds the lock file to the repository and requires review whenever it or a module version changes.